Claude Code shows charts under metrics results that come from Model Context Protocol (MCP) servers, a behavior Anthropic announced on November 20, 2026. These charts are drawn in the terminal by easel, a mod built into Claude Code. A user who would rather not see charts under MCP metrics results can turn them off in `/config`.